**Q: With many agents classifying sites in parallel, how does the gap inventory avoid write conflicts?**

Parallel agents never contend on one file. When the gap inventory step of Anthropic's Claude Code Migration Kit fans out, each classifier writes its own shard:

```
migration/inventory.<category>.tsv
```

The orchestrator merges the shards at the end. It deduplicates on (file, symbol, source_construct) keys, so a partial write costs nothing on retry, and it sorts the result deterministically. The kit's prompt notes that this is the same disk-state pattern as its translation queue.